Multi-tool workflows on the Claude API can cut both latency and token usage when Claude invokes its tools from inside sandboxed code execution. Anthropic first offered this approach as a beta on November 24, 2025, then removed the beta header requirement on February 17, 2026. The feature's name is programmatic tool calling.